If Claude's GitHub App can't reach what a newly added repository entry names within a GitHub organization connected in claude.ai, the Claude Tag API rejects the request. Troubleshooting starts with `error.details.repositories`, which lists every such entry, and continues by comparing those entries with the App's installation and the claude.ai connection. This beta API, available only to Claude Enterprise organizations, labels the failure with status `400` and the code `repository_not_available`.